**Scoring an RFQ with no capability profile or cost history**

Missing plant data narrows how an inquiry is scored in Anthropic's claude-for-manufacturing plugin, and the limit has to be disclosed. Lacking cost history, the score rests only on capability and dates. Lacking a capability profile, the recommendation is constraint-free. Neither condition gets a flag of its own. The intake form contract requires each to be written out in words, in the field called `recommendation_reasoning`.